The App Publishing Checklist in the partner-built Zoom plugin's in-meeting apps guide (anthropics/knowledge-work-plugins) includes four security items for a Zoom App, an app that runs inside the Zoom client. All responses should carry OWASP security headers. HTTPS should be enforced, with a valid SSL certificate. PKCE OAuth should be implemented, and the domain allowlist should be configured.